**Two days lost on this. My Go service uses Claude's tool runner, and I can't get a cache marker onto the wrapper block around my tool's output. Did I miss an option?**

You didn't. The beta tool runner in Anthropic's Go SDK gives you no way to set `cache_control` on the outer `tool_result` block, the wrapper that carries a tool's output back to Claude. The content inside that wrapper is yours, though. Put the prompt caching marker on the text block that your handler returns:

```go
return anthropic.BetaToolResultBlockParamContentUnion{
	OfText: &anthropic.BetaTextBlockParam{
		Text:         fmt.Sprintf("Found 3 documents matching: %s", input.Query),
		CacheControl: anthropic.NewBetaCacheControlEphemeralParam(),
	},
}, nil
```

The `CacheControl` field belongs to the inner `BetaTextBlockParam`, so the change goes in your tool's handler and the runner setup stays as it is.